An empty line from `echo "$server"` during a database swap of self-hosted Claude Managed Agents on Kubernetes means you should check which cluster `kubectl` points to. The variable is meant to contain the server Deployment's name, looked up in the `cma-server` namespace like this:

```bash
server=$(kubectl -n cma-server get deployment -l anthropic.com/role=server -o jsonpath='{.items[*].metadata.name}')
```

That lookup picks the Deployment by label, and the swap's commands for the other components work the same way. The label key is `anthropic.com/role`, set to `server`, `dispatcher`, or `sandbox` depending on the component.